**Is a system prompt instruction a drop-in equivalent of a prefill?**

*I replaced our prefill with a line in `system` saying how to begin. I figure that's the same thing, so can our parser stay as trusting as before?*

They aren't equivalent. A prefill is text in a final `assistant` message that Claude continues, so it sets how the response starts. The Claude Messages API accepts it only on Claude 4.5 and earlier models. An instruction in the `system` field carries no such guarantee about the opening.

Have your code inspect the response's text before using it. If you asked for one letter, for instance, confirm that the text is one of the letters you allow. When the goal is JSON that follows a schema, structured outputs make the response follow that schema.